**Worked example: reading an Anthropic Sandbox Runtime (srt) settings file**

srt reads `~/.srt-settings.json` by default. To use another file, run `srt --settings /path/to/srt-settings.json <command>`. The srt README gives this complete example:

```json
{
  "network": {
    "allowedDomains": [
      "github.com",
      "*.github.com",
      "lfs.github.com",
      "api.github.com",
      "npmjs.org",
      "*.npmjs.org"
    ],
    "deniedDomains": ["malicious.com"],
    "allowUnixSockets": ["/var/run/docker.sock"],
    "allowLocalBinding": false
  },
  "filesystem": {
    "denyRead": ["~/.ssh"],
    "allowRead": [],
    "allowWrite": [".", "src/", "test/", "/tmp"],
    "denyWrite": [".env", "config/production.json"]
  },
  "ignoreViolations": {
    "*": ["/usr/bin", "/System"],
    "git push": ["/usr/bin/nc"],
    "npm": ["/private/tmp"]
  },
  "enableWeakerNestedSandbox": false,
  "allowNestedUserNamespaces": false,
  "enableWeakerNetworkIsolation": false,
  "allowAppleEvents": false
}
```

The file has a `network` object, a `filesystem` object, an `ignoreViolations` map from command patterns to lists of paths, and four top-level booleans, each false here.

Network access follows an allow-only pattern, meaning that all access is denied by default. An empty `allowedDomains` array gives no network access. This example lists GitHub and npm names, two of them with wildcards. None has a port, so each matches any port. A suffix narrows an entry to one destination port, as in `api.example.com:443` or `*.example.com:8443`.

`deniedDomains` is checked first and wins over `allowedDomains`. It takes the same `:port` suffix and also accepts a bare `*` or `*:22` for deny-all. Adding `*:22` here would deny port 22 even for `github.com`, whose portless allow entry would otherwise match.

An IPv6 literal added to the allow list needs RFC 3986-style brackets: `[::1]` or `[2001:db8::1]:443`. srt rejects an unbracketed multi-colon entry as ambiguous, since `2001:db8::1:443` is a valid address in its own right.